# Worked example: matching POST requests to Anthropic Python SDK methods

A developer is porting raw HTTP calls to the Anthropic Python SDK and has six POST requests to translate. POST serves several purposes in these resources, so the path decides the method. `client` is the SDK client, and `params` is a dictionary of keyword arguments.

1. POST /v1/user_profiles has no ID, so it is `client.user_profiles.create(**params)`.
2. POST /v1/user_profiles/{user_profile_id} ends in an ID, which makes it `client.user_profiles.update(user_profile_id, **params)`. A GET on that path would be `retrieve(user_profile_id)`. All three methods return a `UserProfile`.
3. POST /v1/user_profiles/{user_profile_id}/action_urls maps to the nested `action_urls.create`, whose result is a `UserProfileActionURL`.
4. POST /v1/organizations/federation_issuers creates an issuer. The URL uses the single segment `federation_issuers`, while the SDK spells it `client.organization.federation.issuers`.
5. POST /v1/organizations/federation_issuers/{federation_issuer_id} is the issuer's `update`. Like `create` and `retrieve(federation_issuer_id)`, it returns a `FederationIssuer`. A GET on the collection path would be `list(**params)`, returning `SyncPageCursor[FederationIssuer]`.
6. POST /v1/organizations/external_keys/{external_key_id}/validate is `external_keys.validate`, which takes just the key's ID and returns an `ExternalKeyValidateResponse`.

The requests that carry an ID translate as follows, each with its own `params`:

```python
def ported(client, profile_id, issuer_id, key_id, profile_params, url_params, issuer_params):
    client.user_profiles.update(profile_id, **profile_params)
    client.user_profiles.action_urls.create(profile_id, **url_params)
    client.organization.federation.issuers.update(issuer_id, **issuer_params)
    client.organization.external_keys.validate(key_id)
```